**Q: Our build machines still run an older Go toolchain, something before 1.24. I assumed the Anthropic SDK doesn't care much about the Go version. Can I just bump to a newer SDK release?**

Check the toolchain first, because the SDK does have a requirement. Version 1.47.0 of the Anthropic Go SDK (anthropic-sdk-go), released 2026-06-05, began requiring Go 1.24. If you are moving from 1.46.0 or earlier to 1.47.0, upgrade your build machines to Go 1.24 as part of that move. Features that came in the releases after it, such as `claude-sonnet-5` support in 1.54.0 (2026-06-30), sit beyond that requirement too.